An analyst at a shipping insurer wants an agent that can spend a long stretch researching her industry. Her one developer estimates that building it from scratch would become a project of its own.

There is a shorter route through the claude-api skill, Anthropic's package of Claude API knowledge. In a tool where the skill is available, the developer can ask Claude: "Build a deep research agent for my industry." Claude then walks through configuring Claude Managed Agents. Anthropic says this makes long-running research a few prompts rather than a custom project.

Working in Claude Code, the developer can also start the same walkthrough directly:

```
/claude-api managed-agents-onboard
```